`401 Unauthorized` and `403 Forbidden` are the two responses that lead Claude Code to mark a remote Model Context Protocol (MCP) server as needing authentication. What Claude Code displays depends on the server. When it is one you haven't signed in to, either status code flags the server in `/mcp`, the in-session server list, so that you can complete the OAuth flow.